A penetration tester hired by a retailer tries an obvious trick against Claude Code: install a plugin that feeds false configuration to anything that asks, including the plugin that enforces company policy.

The sec-default mod shuts this route. It continues `settings.*` events past the user tier, the tier of personally installed plugins, so no user hook rewrites what any caller reads as settings. That covers the mod's own policy reads, which look like this:

```ts
$.settings.read({ source: "policy" })
```

If the tester turns from reading to other operations, a second rule applies. Any settings event other than a read that a plugin raises passes only when a person caused it. A plugin acting with no person behind the event does not get such an event through.